**Is there a dedicated "commit" or "push" API call in Claude Managed Agents? I've been hunting through the Python client for one.**

You describe the work in plain language instead. With the repository mounted and the GitHub MCP server declared on the agent, send the session a `user.message` event whose text says what you want done:

```python
client.beta.sessions.events.send(
    session.id,
    events=[
        {
            "type": "user.message",
            "content": [
                {
                    "type": "text",
                    "text": "Fix the type error in src/utils.ts, commit it to a new branch, and push it.",
                },
            ],
        },
    ],
)
```

The GitHub MCP server lets the agent create the branch, commit and push. If the repository was mounted without an `authorization_token`, `git push` from the clone fails. Claude Managed Agents is in beta and uses the `managed-agents-2026-04-01` header.